The night before class, a high school teacher needs to know whether the reading will come with his lesson materials or whether he has to bring copies himself.

In English language arts lessons built by the `k12-lesson-plan-creation` skill in Claude for Teachers, the Materials line for the anchor text (the lesson's main reading) says where the text comes from, so the teacher can put it in front of students. Public-domain text ships with the package. Copyrighted text is only cited by title, author, date and source; the teacher provides copies, and Claude is to say so in chat as well. A URL is included only after confirming that it resolves, and otherwise the citation stands on its own. The skill's example:

*"Ain't I a Woman?" — Sojourner Truth, 1851 — public domain, ships on the student page; full text: https://www.nps.gov/articles/sojourner-truth.htm (confirmed).*